**Remembering project notes after a conversation ends**

An assistant that helps with a long project may need notes from Monday's conversation to be available on Thursday. With the Claude API, Claude can write such information to files under your control and read it in a later conversation. Your application executes those calls and returns each `tool_result`, following a schema that Anthropic publishes and trains Claude on. The tool for this job is the memory tool, an Anthropic-schema client tool.